Work that had been part of a job but kept going undone was what employees at the cybersecurity company Cyera were turning to with Claude. It was work "they never had time to do," in the words of Joe Tustin, Cyera's Principal Technologist, Applied AI. His opinion, quoted in Anthropic's case study of the company, was that once people get to "now I'm creating things because I'm having fun," they are "enjoying it a lot more."